The /org-voice-guide skill in Claude for Nonprofits, used in Claude Cowork, needs two inputs. One is the organization's voice or style guide, if it has one. The other is three to five examples of its materials, like newsletters, website pages, grant applications or donor letters. Claude can find these in connected tools, or the user can attach them to the message. The examples should cover each audience the organization writes to, such as donors, funders and the people it serves.